To take a Claude Opus 5.6 request in the Messages API off fast mode and run it at standard speed, look in two places: the request parameters and the headers. From the parameters, delete `speed`, which C# and Go code writes as `Speed`. Among the headers, check whether the fast mode beta header is being sent, and drop it too if so. That header is `fast-mode-2026-02-01`.